# How to update the request when moving to `computer_toolset_20260801`

The computer use tool gives Claude screenshot, mouse and keyboard control through the Claude API. An integration on the beta `computer_20251124` or `computer_20250124` version keeps working unchanged on the models listed for that version. Upgrade it before you switch to a model, such as Claude Opus 5.6, that accepts `computer_toolset_20260801` but not your version. The steps below cover the request. Ship them together with the agent loop changes that the migration also needs.

1. **Drop the computer use beta header.** Remove `anthropic-beta: computer-use-2025-11-24` or `anthropic-beta: computer-use-2025-01-24`. In an SDK, delete `betas` (`Betas` in C# and Go, `.addBeta()` in Java, `.add_beta()` in Rust) and call the Messages API on the standard client instead of the beta namespace.
2. **Rewrite the `tools` entry.** Change `type`, then delete `name`, `display_width_px`, `display_height_px`, `display_number` and `enable_zoom`. The toolset rejects each one.
3. **Decide on zoom.** The old `enable_zoom` defaulted to `false`, but the toolset turns zoom on by default. Disable it if your environment doesn't implement it. Otherwise implement zoom and omit `configs`.
4. **Relocate `defer_loading`.** If the entry has it, move it into `configs`, with one identical value on every enabled member (the toolset's individual tools, such as `screenshot`).
5. **Replace the streaming header.** Sending `fine-grained-tool-streaming-2025-05-14` with the toolset returns a 400 error. Set `eager_input_streaming: true` on each user-defined tool that needs fine-grained streaming. Without that field, the feature turns off and no error appears.

Before:

```json
{
  "type": "computer_20251124",
  "name": "computer",
  "display_width_px": 1024,
  "display_height_px": 768,
  "display_number": 1
}
```

After, with zoom kept off:

```json
{
  "type": "computer_toolset_20260801",
  "configs": {
    "zoom": { "enabled": false }
  }
}
```